**How to follow and join discussions in the MCP Inspector V2 Working Group**

Inspector V2 is a new web-based inspector for the Model Context Protocol (MCP), redesigned from the ground up for maintainability and reliability. It is built by the Inspector V2 Working Group (WG), part of the MCP community. These steps show where the group talks and meets.

1. **Open the main channel.** The group's primary channel is `#inspector-v2-wg` on the MCP Discord.
2. **Use GitHub for asynchronous threads.** Those discussions take place in GitHub Discussions in the `modelcontextprotocol/inspector` repository.
3. **Read the agenda.** It is posted at least 7 days before each meeting.
4. **Attend the Working Session.** It runs for 60 minutes every Wednesday at 11:00 America/New_York, at meet.modelcontextprotocol.io/tag/inspector-v2-wg, and it covers technical discussion and proposal review.
5. **Catch up on a missed meeting.** Notes appear in the "Meeting Notes — Inspector V2 WG" discussion category. That category is in the `modelcontextprotocol/modelcontextprotocol` repository, which is a different repository from the one used for asynchronous discussion.
6. **Check the quarterly updates.** They are posted to the WG's GitHub Discussions category.

It helps to know who is who. Three WG Leads run the group, each with an ongoing term and Maintainer level: Cliff Hall of Futurescale (Discord name seaofarrows), Ola Hungerford of Nordstrom (olaservo) and Bob Dickinson of TeamSpark.ai (rddthree). Tobin South of Anthropic (tobinsouth) takes part at Member level.